**Before I hand off this Claude Managed Agents setup, a teammate asked where our wiki's MCP server password or token is supposed to live. What's the intended home for it?**

In a vault. Claude Managed Agents keeps the credentials that Model Context Protocol (MCP) servers require in vaults. When the MCP server uses OAuth, its tokens go in a vault credential of type `mcp_oauth`.

A self-hosted server adds two conditions for OAuth. It refuses the credential unless it has an encryption key or a secret manager; the Kubernetes and Docker Compose installs set the key. It also needs the token endpoint's exact hostname in `mcp.allowed_hostnames`, or it can't refresh the access token and the agent loses access when that token expires:

```yaml
mcp:
  allowed_hostnames:
    - mcp.example.com
    - auth.example.com
```